**Q: Before I turn on an extension in an app that negotiates an older MCP version, is there anything I should verify?**

Two things, if the negotiated Model Context Protocol version is `2025-11-25` or earlier.

First, check your SDK. On these versions extensions are advertised in `capabilities.extensions` during the `initialize` handshake, but that field isn't in the published schemas and isn't required for conformance. Confirm that your SDK can both send and receive it.

Second, check the extension. Confirm that it supports the protocol version your client and server negotiated.

At run time, also look at what the peer declared. If its capabilities omit `extensions`, or omit the extension you want, treat that extension as unsupported, then fall back to core behavior or reject the request with an appropriate error if the extension is mandatory.